**Press and release as separate steps: does the Claude Messages API's `computer` toolset have that?**

Yes, for the left button it has a pair of tools. `left_mouse_down` presses and holds the left mouse button at the current cursor position, and its input type is `ComputerLeftMouseDownInput`. `left_mouse_up` releases the left mouse button, and its input type is `ComputerLeftMouseUpInput`. The press happens where the cursor already sits, which differs from `left_click`, a tool that can be given an (x, y) pixel coordinate. Calls to the two tools are represented by `ComputerLeftMouseDownToolUseBlock` (with `name: "left_mouse_down"`) and `ComputerLeftMouseUpToolUseBlock` (with `name: "left_mouse_up"`), and both blocks carry `toolset_name: "computer"`.